When a `client_credentials` request reaches Okta without a granted scope, Okta rejects it, and the workload gets no token to exchange for Claude API access through Workload Identity Federation. Two items on the custom authorization server address this. The first is a scope available to the service app; `anthropic.access` is an example name. The second is an access policy containing one or more rules that permit the service app to request that scope.